# Worked Example: An Ownership Table for a Study-Notes App (Claude Files API, Python SDK)

Students upload plain-text notes and ask Claude to quiz them. The notes are stored with the Files API, which returns a `file_id` for each upload. The design rule is that this ID never comes from the student or any other untrusted source, since a supplied ID would let one student read another's notes. The server holds the IDs and records who owns what.

In the sketch below, `client` is a Python SDK client and a dictionary stands in for a database table.

```python
owned = {}  # (user_id, note_name) -> file_id

def store_note(user_id, note_name, path):
    uploaded = client.files.upload(
        file=(note_name, open(path, "rb"), "text/plain"),
    )
    owned[(user_id, note_name)] = uploaded.id

def quiz(user_id, note_name):
    file_id = owned[(user_id, note_name)]
    return client.messages.create(
        model="claude-haiku-5-5",
        max_tokens=1024,
        messages=[
            {
                "role": "user",
                "content": [
                    {"type": "text", "text": "Quiz me on these notes."},
                    {"type": "document", "source": {"type": "file", "file_id": file_id}},
                ],
            }
        ],
    )
```

`client.files.upload` takes a `file` tuple of filename, file opened in binary mode and MIME type, and `uploaded.id` is the value to save. The student picks a note by name, and the lookup is keyed on the signed-in user that the server determines.

The model here, `claude-haiku-5-5`, is one of the Files API's supported models. Others include `claude-sonnet-5-6`, `claude-opus-5-6`, `claude-fable-5-2` and `claude-mythos-5-2`, along with earlier ones such as `claude-sonnet-4-6`, `claude-opus-4-5-20251101` and `claude-haiku-4-5-20251001`.

For upkeep, the Files API has list, retrieve and delete operations. When a student removes a note, the server can find its ID in the table, delete the stored file and drop the row.